A yoga studio owner wants a weekly reminder to go out to her members while she is teaching. Claude Cowork's scheduled tasks suit recurring work like this, but they run while nobody is watching, so she would not be there to catch a wrong date or an awkward message. At the start, she should prompt the scheduled task to draft the reminder for her review instead of sending it on her behalf, with a line such as "Don't message anyone — draft only." Each week she reads the draft, corrects what is off, and sends it herself. The draft-only setup stays in place until she is confident that the task runs the way she needs it to.